**Design note: one default dialect with an explicit override in MCP**

SEP-1613 (created 2025-10-06) had to decide how the Model Context Protocol (MCP) identifies the JSON Schema version, or dialect, of a schema embedded in a message. This note covers the design as accepted; the current MCP specification and its changelog are authoritative for later changes.

**Decision.** JSON Schema 2020-12 is the default. A schema MAY carry a `$schema` field to declare a different dialect. The proposal shows the form of an explicit declaration with the 2020-12 URL:

```json
{
  "$schema": "https://json-schema.org/draft/2020-12/schema",
  "type": "object",
  "properties": {
    "name": { "type": "string" }
  }
}
```

**Why this version.** The Go SDK and the Python SDK (via Pydantic) already preferred or used 2020-12. Its validation capabilities and composition support were better, several maintainers and community members argued for it over draft-07, and it was the stable version as of 2025.

**Why permit an override.** An explicit declaration supports migration paths for existing schemas, gives flexibility with no protocol change, and follows JSON Schema best practices.

**Options turned down.** Draft-07 as the default lost out after community feedback because it is older and less capable. Having no default was judged unnecessarily verbose, since it adds boilerplate. Treating multiple versions as equals was rejected for creating unpredictability and fragmentation.

**Compatibility.** The proposal calls the change technically a clarification and not a breaking change. Existing schemas without `$schema` default to 2020-12, and basic schemas built from `type`, `properties` and `required` work across versions. Schemas that assumed draft-07 by default may still need migration.